**How can I tell whether Claude itself asked for my tool or whether some running code did?**

Inspect the `caller` field on the client `tool_use` block. With programmatic tool calling on the Claude API, code running inside the `code_execution` tool calls your client tools, and `caller` names the `code_execution` block that made the call.

The distinction changes what the response means. Ordinarily, a server tool call that sits beside a client call with no result block is deferred and has not run. Under programmatic tool calling, the code has already started and is paused while it waits for your output. Sending `tool_result` blocks then resumes that execution. The user message has the same form in both cases, though programmatic calling also needs the `id` from the response's `container` field.